**How do I size the buffer that holds emitted MCP events? Time limit, count limit?**

Both are available. The example Python server SDK in the non-normative appendix of SEP-3415 (MCP Events Extension, created 2026-10-05) takes an `EmitBuffer` through the `emit_buffer` argument of `MCPServer`:

```python
server = MCPServer(
    emit_buffer=EmitBuffer(
        max_age=timedelta(minutes=10),   # retain 10 minutes of events
        max_events=10_000,               # cap per event type
    ),
)
```

`max_age` sets how long emitted events are retained, which is ten minutes here. `max_events` caps the number of events kept, and the cap applies per event type, so 10,000 is not a server-wide total. This in-memory ring buffer is what `events/poll` reads for emit-only event types, which are event types declared with `emit_only=True` and no check function.